Priya runs infrastructure for an online game and has an agent that reads server logs to explain crashes. The logs are huge and mostly noise, yet every line lands in the conversation, and her token usage climbs with each investigation.

Programmatic Tool Calling (PTC) with the Claude API addresses this. PTC lets Claude write code that calls tools inside the Code Execution environment, and that code can discard irrelevant material before it reaches the model's context window, the text the model actually reads. For large and noisy files such as Priya's logs, Claude's code can grep for the key information and pass along only the matching parts. Filtering at this stage can dramatically reduce token consumption. A Claude Cookbook tutorial published November 24, 2025 illustrates PTC in Python with `claude-sonnet-4-6` and a mock API that returns large results.